Streaming with server-side fallback counts some text in two places. Whatever the first model wrote before declining is part of that model's output tokens, and the same text is also part of the fallback model's input tokens. Each attempt's counts appear in `usage.iterations`. Server-side fallback is a beta feature of the Claude API that retries a refused request on another model and returns one response.